# Design note: delivery modes for an MCP Events server

**Context.** Our Model Context Protocol (MCP) server will implement the Events extension, through which clients subscribe to upstream events. The extension has three delivery modes: poll, push and webhook. We need to decide which to build.

**Evidence.** The entries below come from the community-maintained MCP Extension Support Matrix. An entry that names modes means the client supports those modes and no others.

- *Push reaches* Claude Code, OpenCode, Docker Agent and the fast-agent framework. For OpenCode and Docker Agent, push is the sole option.
- *Webhook reaches* ChatGPT, Hermes Agent, OpenClaw and the frameworks mcp-use and Eve. ChatGPT, Hermes Agent, OpenClaw and Eve accept nothing else.
- *Poll reaches* Claude Code, fast-agent and mcp-use. Each of these has a second mode: Claude Code and fast-agent pair poll with push, and mcp-use pairs poll with webhook.

**Analysis.** No single mode serves both Claude Code and ChatGPT, since Claude Code supports poll and push without webhook, and ChatGPT supports webhook only. Poll plus webhook would cover those two but miss OpenCode and Docker Agent. Push plus webhook covers all nine clients named above.

**Decision.** Build push and webhook first. Poll is deferred because none of these nine clients depends on it exclusively.

**Risk.** Most of these client implementations were written before SEP-3415 reached Final and follow the draft specification, so each target client gets its own test run.